**Common methods on the Component View `client`**

The `client` object in Component View, the embeddable option of the Zoom Meeting SDK for Web, offers a set of common methods. `getCurrentUser()` and `getParticipantsList()` give the current user and all participants. `mute`, `muteAudio` and `muteVideo` are awaited, and the latter two take a `userId`. `leaveMeeting()` leaves, while `endMeeting()` ends the meeting and is available to the host only.

```javascript
const currentUser = client.getCurrentUser();
const participants = client.getParticipantsList();

await client.mute(true);
await client.muteAudio(userId, true);
await client.muteVideo(userId, true);

client.leaveMeeting();
client.endMeeting(); // host only
```